Late in the afternoon, a site reliability engineer gets a chat message containing an ID that begins with `rvc_` and a request to "just check what this is". He'd like one terminal command, with no program to write.

That ID belongs to a compliance review case, a record of an organization's messages that Anthropic flagged and sent to the organization to review. The Claude API's beta Get Review Case endpoint reads it, and curl is enough. He puts the ID in `CASE_ID`, puts an Admin API key with the `read:compliance_review_cases` scope in `ANTHROPIC_API_KEY`, and runs:

```bash
curl https://api.anthropic.com/v1/compliance/review/cases/$CASE_ID \
    -H 'anthropic-version: 2026-10-21' \
    -H "Authorization: Bearer $ANTHROPIC_API_KEY"
```

A 200 response returns the case as JSON, listing the messages by ID without their content. A 404 means the case doesn't exist, the key can't reach it, or Anthropic hasn't sent it.